**Decision guide: how wide should `subject_prefix` be in a GitHub Actions federation rule?**

With Workload Identity Federation (WIF), a GitHub Actions run presents a GitHub-signed identity token in exchange for access to the Claude API. An Anthropic federation rule acts as the gate: it matches the token's subject claim, `sub`, along with claims such as `ref` and `repository_owner`, and so determines which runs can authenticate. The rule's `subject_prefix` field is the part that applies to the subject.

Choosing a value starts with knowing what GitHub puts in `sub`. The repository comes first, and the ending reflects the trigger. A branch push produces `repo:<owner>/<repo>:ref:refs/heads/<branch>`. A run for a pull request produces `repo:<owner>/<repo>:pull_request`. A deployment gated by an environment produces `repo:<owner>/<repo>:environment:<name>`.

**When one kind of event needs access,** write out the specific subject. For pushes to `main`, that is:

```json
"subject_prefix": "repo:your-org/your-repo:ref:refs/heads/main"
```

**When several event types from the same repository must match one rule,** the differing endings (`ref:...`, `environment:...`, `pull_request`) get in the way of a single specific subject. This is the only case for loosening the prefix to `repo:your-org/your-repo:*`, and the wildcard should come with a `claims.ref` constraint:

```json
"match": {
  "subject_prefix": "repo:your-org/your-repo:*",
  "audience": "https://api.anthropic.com",
  "claims": {
    "repository_owner": "your-org",
    "ref": "refs/heads/main"
  }
}
```

In either case, the rule should cover only the runs you mean to trust and be as narrow as the workload permits.